**Q: Getting a 400 whenever my iOS app calls Claude Opus 5.6 via App Attest. What should I check?**

Check whether your organization has legacy zero data retention (Legacy ZDR). Claude Opus 5.6 is a Covered Model, one of the models that require 30-day data retention, and under Legacy ZDR an App Attest app's requests to Covered Models return a 400 error.

A successful test with an API key doesn't rule this out. The error occurs even if your Developer API keys can call the same models with Legacy ZDR. To let the app's requests through, enable 30-day retention for the app's workspace, bearing in mind that the setting covers that workspace's Developer API key requests as well.